If `CLAUDE.md` content shows up in a Claude Code conversation after a file was mentioned, the mention can be the reason. `CLAUDE.md` files that sit next to a referenced file, or in any of its parent directories, are added to the context along with it. The trigger is the `@` file reference, for example `@src/utils/auth.js`.